**Refactoring note: replacing a hand-written shell tool with the Claude bash tool (Python SDK)**

Our agent used to describe its own shell tool to Claude, complete with a name we chose and an `input_schema` we maintained. This change swaps it for the Anthropic-provided bash tool in the Claude API. The smallest working request is now:

```python
client = anthropic.Anthropic()

response = client.messages.create(
    model="claude-opus-5-6",
    max_tokens=1024,
    tools=[{"type": "bash_20250124", "name": "bash"}],
    messages=[
        {"role": "user", "content": "List all Python files in the current directory."}
    ],
)
```

**What was deleted.** The `input_schema` is gone. The bash tool is schema-less: the schema for its inputs is built into Claude's model, and an application can neither supply nor modify it.

**What was renamed.** Our old tool name could not be kept. The definition has two required fields. `type` carries the tool version, and the current one is `bash_20250124`. `name` has exactly one permitted value, `bash`.

**What the handler must now parse.** The built-in schema gives Claude two input fields, `command` and `restart`, which appear in two shapes. The first runs something:

```json
{
  "command": "ls -la *.py"
}
```

The second asks for the session to be restarted:

```json
{
  "restart": true
}
```

`restart` is optional. `command` is required except when `restart` is in use, so the second shape legitimately arrives with no `command` at all. The old handler assumed every call contained a command string, and it would have failed on a restart request. The new handler checks `restart` first and reads `command` only when no restart was requested.